**Billing Addresses setting for sales-assisted Team and Enterprise plans**

The Billing Addresses page, found at Settings > Billing > Billing Addresses, lets customers on sales-assisted Claude Team plans and Claude Enterprise plans update their billing address directly. A change made there takes effect immediately for future invoices. The address entered determines how taxes are calculated on Claude purchases, so it should be the primary place of business receiving the product.